While writing a small wrapper function, Adaeze has to decide what argument it takes. She wants to fetch an eligibility list file from the Claude API and wonders whether to pass a list name, a version number or something else.

The Download Eligibility List endpoint takes one path parameter, `eligibility_list_id`, and it is a string. Although the name mentions a list, the value identifies a version: it is the ID of the version whose file she wants. Such IDs have the form `elst_...`. Her function should therefore accept that string and place it in the path:

```
GET /v1/user_profiles/eligibility_lists/{eligibility_list_id}/content
```

If no version that her organization can read has the ID, the response is HTTP 404 with `eligibility_list_not_found`. The endpoint is a beta (header `anthropic-beta: platform-efs-attestation-2026-11-05`) limited to platforms that Anthropic has approved for this.